After a disappointing grant proposal draft, Amara, who coordinates a community garden, changed everything at once. She rewrote her prompt, picked a larger Claude model and turned up another setting. The next draft was better, but she has no idea which change did it or which to keep.

The recommended order for fixing a Claude result avoids this. First, check that the prompt and files gave Claude what it needed; Amara might simply have forgotten to attach the funder's criteria. Then change one setting at a time in the model menu next to the send button. Start with effort, which signals how hard the chosen model should work, and look at what comes back. If the draft still falls short, switch to a more capable model, for example from Sonnet to Opus. Changing a single setting each time makes it clear what made the difference.